**Q: Why automate incident response for AI agents at all? Our security team is competent and can handle alerts by hand.**

The argument in Anthropic's Zero Trust for AI agents guide is about time. Detecting an anomaly matters only if the response comes quickly enough to contain the damage, and manual response creates delays during which a compromised agent continues operating. Automated response limits exposure by acting immediately, with actions that range from terminating sessions to revoking credentials at machine speed. People remain in the process: the guide pairs this argument with a rule to automate the bookkeeping around incidents while leaving the decisions to humans.